`aws:SourceAccount` conditions and IP-based restrictions are both left out of the AWS KMS key policy when you set up a customer-managed encryption key (CMEK) on Claude Platform on AWS. For `aws:SourceAccount` the reason lies in the request itself: when Anthropic calls the key, it sends the source ARN only. Limiting access to your organization's AWS account is the job of the `aws:SourceArn` condition, which stays on both statements that name the service principal `aws-external-anthropic.amazonaws.com`.